**Q: If I give a plugin marketplace a default installation setting through the Claude API, does it only reach the Plugins already in it?**

No. In the Claude API's beta Organization endpoints, the Update Plugin Marketplace call sets the default installation setting of one of the organization's own plugin marketplaces, and that default also applies to Plugins added later. An installation setting says which members a Plugin is for. Any Plugin in the marketplace that lacks a setting of its own takes the default as its organization-wide setting. A `GET` on the same path retrieves the marketplace by ID.

```
GET  /v1/organizations/plugin_marketplaces/{marketplace_id}
POST /v1/organizations/plugin_marketplaces/{marketplace_id}
```

The `POST` sets the default, and it is described for the organization's own marketplaces.